Launch night for a recipe-scaling app's business tier: the deploy pipeline connects storage to a workspace, runs a smoke test seconds later, sees a 503 error, and rolls everything back.

The rollback was premature. With Enterprise Frontier Safeguards (EFS) on Claude Platform, Messages API requests can return a 503 error named `storage_not_ready` after a workspace gets a bucket. The fix is to try again in a minute.

The pipeline needs two changes. When it meets `storage_not_ready` after the bucket is attached, it should pause for a minute and send the request again before declaring failure. It should also verify the setup before any real traffic goes to that workspace, so customer requests are held back until that check is done.